CPR 31.22 is the England & Wales rule that Anthropic's privilege-log-review skill, in the claude-for-legal litigation-legal plugin, cites for limits on disclosed documents. According to the skill, documents obtained through disclosure are subject to the implied undertaking, meaning that they may be used only for the purpose of the proceedings in which they were disclosed. It lists three exceptions: the court grants permission, the disclosing party consents, or the document has been read in open court. The skill adds that use without permission for a different matter, a different claim or a commercial purpose is a contempt.